**Naming inside underscore-prefixed files in anthropic-sdk-python**

The CLAUDE.md contributor guide of anthropics/anthropic-sdk-python, Anthropic's Python SDK, says underscore prefixes are for public modules only. In a file whose own name starts with `_`, no function, class or constant takes an underscore prefix. The guide gives two reasons: the file name already marks the contents as private, and a second underscore makes pyright's `reportUnusedFunction` check fire on helpers that other modules use. TypeVars are treated differently and always keep the `_T` spelling.